**So when the RTMS client leaves, the Zoom plugin's GPT summarizer stops its timer and produces one last summary. Have I got that right?**

You have. In the OpenAI/GPT summarization example of the Zoom plugin (anthropics/knowledge-work-plugins), the `onLeave` handler on the `@zoom/rtms` client first calls `clearInterval(summaryInterval)`, which ends the timer behind the 5-minute summaries. It then rebuilds the full transcript and requests a final summary from `openai.chat.completions.create` with `model: "gpt-4"`. The system message for this last call differs from the periodic one:

```
Create a comprehensive meeting summary with:
- Key topics discussed
- Decisions made
- Action items with owners
- Follow-up items
```

The reply is logged with the label `Final Summary:`.